For research on EMA and EU regulatory material, one Claude Marketplace plugin states coverage of EUDAMED, MDCG guidance, EudraLex, and CTIS and EU CTR trials. Orphan and PIP decisions, committee documents, guidelines and EPARs appear in the same group. The plugin that lists these EMA and EU datasets on its claude.com page is Rhizome AI, a tool for answering health authority questions.